`thinking: {type: "disabled"}` is the Claude API setting that asks for thinking to be turned off, and support for it depends on the model. Claude Opus 4.8 and Claude Opus 4.7 accept it. Claude Fable 5, Claude Fable 5.1 and Claude Fable 5.2 return a 400 when a request contains this value:

```json
{"thinking": {"type": "disabled"}}
```

For those three Fable versions, leave the `thinking` parameter out of the request entirely.